# Thinking retention and the two caches of the advisor tool

The advisor tool (beta, Claude Messages API) lets an executor model consult a stronger advisor model during generation. Two prompt caches can be involved, and they work independently of each other.

The executor-side cache treats the `advisor_tool_result` block as ordinary content. If a later request places a `cache_control` breakpoint after that block, the cache hits. Whether the client received the advice as `text` or as `encrypted_content` makes no difference, because the executor's prompt holds the plaintext advice in both cases.

The advisor-side cache, switched on by the `caching` field of the tool definition, covers the transcript that the advisor reads. It depends on a stable prefix: every advisor prompt is the previous one plus one appended segment. When it works, the second and later `advisor_message` entries in `usage.iterations` show a non-zero `cache_read_input_tokens`.

The context-editing setting `clear_thinking` can break that stability. Any `keep` value except `"all"` shifts the quoted transcript on every turn, and the advisor-side cache misses. The advice is no worse, but it costs more.

A request can run into this without configuring anything. With thinking on and no explicit `clear_thinking` configuration, the default depends on the model:

| Default | Models |
| --- | --- |
| Keeps all turns | Claude Opus 4.5 and later Opus models, Claude Sonnet 4.6 and later Sonnet models, Claude Haiku 5.5, Claude Fable and Claude Mythos models |
| `keep: {type: "thinking_turns", value: 1}` | Opus models before Claude Opus 4.5, Sonnet models before Claude Sonnet 4.6, Haiku models through Claude Haiku 4.5 |

The second row triggers the misses. Setting `keep: "all"` preserves the advisor's cache.